`mcpScheduledTaskApprovalLifetimeDays` in Claude Desktop on 3P (2.7032.0 or later) limits more than MCP tool approvals. It also sets how long a scheduled task in the Claude tab keeps its approval to delete files in a folder. That approval lasts the number of days in the key, or 30 days while the key is unset. The prompt doesn't offer the approval, and stored ones aren't used, in two cases: the key is `0`, or it is unset while `mcpPersistentAlwaysAllowEnabled` is `false`.